A lab manager, Tomás, wants one training resource for a mixed group: two bench technicians, a computational biologist and a clinical researcher. One technician has never used an AI tool, and nobody can spare more than a few minutes between tasks.

AI Fluency for Scientists (beta) on Claude Academy fits the whole group. It is meant for working scientists in the life sciences, whether their work is bench, computational or clinical, and it requires no AI experience. Each of its 40 lessons takes 2 to 7 minutes, short enough to fit a wait at the centrifuge. Most lessons are hands-on exercises in Claude, so Tomás should tell his team to expect to do the work in Claude as they go. The full course runs about 3 hours and has no completion badge.